`400 invalid_request_error` has two advisor-specific causes when a Claude API request includes the advisor tool (beta). One is an invalid pairing: the advisor (the `model` in the tool definition) must be at least as capable as the executor (the request's top-level `model`), so `claude-sonnet-4-6` cannot advise `claude-sonnet-5`. The other is data retention: an advisor model that requires it, such as Claude Opus 5.6, is rejected when the organization doesn't meet that requirement. For the second case, `claude-opus-5-5` is the advisor to use.